An investment firm looking for a starting point to adapt to its house methods has several published options. Some address equity research, financial analysis, private equity, and fund administration within financial services, while others serve legal and finance teams or code modernization. These are the open-source plugins that Anthropic publishes, listed in Chapter 16 of its guide "The AI investment firm."